Next sprint, a 3D-printing farm plans to make its C# controller survive network drops. Its Claude agent starts print jobs through a custom tool, meaning code that the controller runs itself before sending back a result.

One change must ship first. In a Claude Managed Agents (beta) session's history, a call whose result failed to send looks like it's still waiting, so recovery code could print the same part twice. Before adding reconnects, give the tool runner this order:

1. Store the call's ID (`call.ID` on the `BetaManagedAgentsAgentCustomToolUseEvent`) before the tool starts.
2. Run the tool.
3. Store the output before sending it.
4. Send the `BetaManagedAgentsUserCustomToolResultEventParams`.

The storage has to outlive the client, so an in-memory dictionary doesn't qualify. When a stored call later shows up as waiting, resend its output, or send an error result saying that the outcome is unknown.